**Q: I'm new to running Claude Managed Agents on our own servers. What happens when a conversation grows too large, in bytes, to send to the model in one request?**

The server tries to shrink it first. On self-hosted Claude Managed Agents, `limits.max_model_request_bytes` sets the most bytes of messages that one model call can hold. The default is `67108864`, which is 64 MiB, and the environment variable is `CMA_LIMITS__MAX_MODEL_REQUEST_BYTES`.

When the messages are over that size, the server drops images and PDFs, then summarizes. If the messages still don't fit after both steps, the session ends permanently.

Raise this limit only if your model calls go through a model gateway that accepts larger calls. Any value other than the default should be at least 1 MiB.